Ana, a developer at a ski rental shop, got Claude to request her weather function through the Claude API, and her code ran it. She now has the output in a variable and was about to paste it into a plain sentence for the next request.

The Claude API has a dedicated format for this. A tool's output goes back as a user message containing a `tool_result` block. Its `tool_use_id` is the id of the matching `tool_use` block, the block in which Claude requested the call, and its `content` is the result. In the Claude TypeScript SDK, with `response` as Claude's reply and `messages` as the conversation:

```typescript
function runTool(name, input) {
  switch (name) {
    case "get_weather":
      return `${input.city} today: 34F, snow flurries`;
  }
}

messages.push({ role: "assistant", content: response.content });

const toolResults = response.content
  .filter((block) => block.type === "tool_use")
  .map((block) => ({
    type: "tool_result",
    tool_use_id: block.id,
    content: runTool(block.name, block.input),
  }));

messages.push({ role: "user", content: toolResults });
```

The id ties each result to its call.